**Customer.io plugin: what it connects**

The Customer.io plugin is an entry in the Claude marketplace, found at claude.com/marketplace/plugins/customer-io. Its job is to connect Claude to Customer.io, and it makes that connection with the official Customer.io MCP connector. The listing presents this connector as the means by which users work with Customer.io from Claude, including work in Journeys and in Design Studio.